**Q: We already use the Azure Identity client library, and the same code runs on VMs, Container Apps and AKS. Do I really need per-platform HTTP calls to get a token for the Claude API?**

You can skip them. Get the Microsoft Entra token from `DefaultAzureCredential` with the scope `api://<APP_ID>/.default`, where `<APP_ID>` is the client ID of the app registration that represents the Claude API audience. The library selects the correct token endpoint on every Azure platform, including Azure Kubernetes Service (AKS) with Entra Workload Identity.

Then supply that token through the Anthropic SDK's identity token option for Workload Identity Federation. In Python the option is `identity_token_provider`, and you pass it a function that returns the token. The SDK handles the exchange for an Anthropic access token and the refreshes.